# Troubleshooting: an expected method is missing from a Rust SDK accessor

**Symptom.** Code written against the Anthropic Rust SDK (`anthropic-sdk-rust`) does not compile because an accessor on the client lacks a method that the author assumed was there.

**Cause.** The accessors do not all offer the same operations. Check the one in use against the cases below.

*Organization API keys.* There is no way to create or delete a key through `client.organization().api_keys()`. Its three methods are `list(ApiKeyListParams)`, which calls `GET /v1/organizations/api_keys` and returns `Page<ApiKey>`, and `retrieve(ApiKeyRetrieveParams)` and `update(ApiKeyUpdateParams)`, which use `GET` and `POST` respectively on `/v1/organizations/api_keys/{api_key_id}` and return `ApiKey`.

*Federation issuers.* `client.organization().federation().issuers()` has no delete method. It has `archive(IssuerArchiveParams)`, which posts to `/v1/organizations/federation_issuers/{federation_issuer_id}/archive` and returns a `FederationIssuer`. The same type comes back from `create(IssuerCreateParams)`, `retrieve(IssuerRetrieveParams)` and `update(IssuerUpdateParams)`, while `list(IssuerListParams)` returns `Page<FederationIssuer>`.

*Skills.* `client.skills()` has no update method. It offers `create(SkillCreateParams)` at `POST /v1/skills` and `retrieve(SkillRetrieveParams)` at `GET /v1/skills/{skill_id}`, each returning `Skill`. It also offers `list(SkillListParams)` at `GET /v1/skills`, returning `Page<Skill>`, and `delete(SkillDeleteParams)` at `DELETE /v1/skills/{skill_id}`, returning `DeletedSkill`.

*Models.* `client.models()` has only two methods, both of them `GET` requests. `retrieve(ModelRetrieveParams)` fetches `/v1/models/{model_id}` as a `ModelInfo`, and `list(ModelListParams)` fetches `/v1/models` as a `Page<ModelInfo>`.

**Fix.** Rewrite the call with a method that the accessor has, pass that method's own params struct, and adjust the surrounding code to the type that awaiting it returns.